Every morning, a veterinary supply distributor's backend splits a long order history into chunks and sends them as chat messages so that an AI agent can spot restocking trends. The chunking code is fragile, and the agent would do better with the real file on disk.

Claude Managed Agents, in beta under the `managed-agents-2026-04-01` header, has a two-step route for this. The backend uploads the order history through the Files API. It then mounts the upload in the session's sandbox, the workspace in which the agent reads and processes files. The mounted file is a read-only copy, so the agent writes any modified version to a new path.

The route differs on one platform. Sessions on Amazon Bedrock receive their files without the Files API, so upload-and-mount code is not the pattern to follow there.